Four checks address API key problems in the ElevenLabs <> Claude voice assistant cookbook from Anthropic's claude-cookbooks repository. Confirm that `cp .env.example .env` was run, that both keys are set correctly in `.env`, that neither has typos or extra spaces, and that the ElevenLabs key has its minimum permissions: text to speech, speech to text, and read access on voices and on models. The symptom these checks answer is `AssertionError: ELEVENLABS_API_KEY is not set` or `AssertionError: ANTHROPIC_API_KEY is not set`.